**Before and after Claude Managed Agents at ABC Legal**

Anthropic's customer story of August 17, 2026 describes several changes at ABC Legal, a U.S.-based legal document delivery company, after CTO Brandon Fuller deployed Claude Managed Agents.

| Area | Before | After |
|---|---|---|
| Where agents run | As scheduled tasks on individual desktops | Always on, in the cloud |
| A customer's EvidenceChain.com records | An account manager's weekly manual chore | Delivered daily by an agent |
| Diagnosing a rejected filing | Hours of an employee's day | About a minute |
| First pass on operational backlogs | Repetitive work a person would otherwise do | Handled by an agent |

**Hosting.** Fuller moved agents off personal machines so they could run unattended and so he could see in one place what existed, what it cost and whether it ran. The deployment provided one common deployment structure, shared workspaces and a single audit and billing surface.

**Records.** EvidenceChain.com is the company's proprietary site where courts, plaintiffs and defendants look up service completed in the field. The EvidenceChain™ Delivery Agent pulls a database report for matching jobs, retrieves each PDF using the Managed Agent's built-in browser, and sends it to the customer's FTP server. Its builder, an account manager with no prior automation experience, described it to Claude Code and had it in about an hour.

**Rejections.** A court's rejection of a filing automatically triggers the eFiling Rejection Diagnoser, which reads the job details, checks the court's rules and posts its diagnosis to Slack.

**Operations.** The Service-Overdue-Nudger works the tier-1 layer of the backlogs and drafts tiered daily outreach messages, which need human approval. A separate review agent, Charvis, checks completed service jobs and was reported to agree with the compliance team about 98% of the time.